**Decision guide: who the Letta and Browserbase webinar on Claude Opus 4.8 is meant for**

Anthropic aims its on-demand webinar "Building Agents with Claude Opus 4.8: Live Demos with Letta and Browserbase" at two kinds of viewer: those still evaluating Claude for a product and those already building on it. The advertised contents can be matched to what a viewer wants to find out.

*To see the model inside working products:* the session has two live product demos, in which Letta and Browserbase present their integrations of Claude Opus 4.8 with real workflows and results.

*To judge fit for a use case:* according to Anthropic's description, the speakers share what makes Claude Opus 4.8 "uniquely capable" for the two companies' use cases. That wording is Anthropic's, and it refers to the use cases of Letta and Browserbase.

*To learn from another team's difficulties:* under the heading "Honest lessons learned," the description promises an account of what surprised the teams and what did not work at first. It also mentions the challenges that they navigated.

*To inform design choices:* the description says that the speakers discuss the design decisions that unlocked the most value from Claude Opus 4.8.

*To hear practitioners answer questions:* the program lists a Q&A with the two product builders and an Anthropic team member, who are described as working with Opus 4.8 every day.